A game studio's coding agent runs on Claude Opus 5 and can hand work to subagents, which are helper agents it launches. The team watches it start one helper to read two files and another to review its own patch. They want wording that says when handing off is justified.

Because Claude Opus 5 delegates more readily than prior models, the prompt should name the cases that warrant it. This instruction does so:

```text
Delegate to a subagent only for large tasks that are genuinely independent and parallelizable, such as a wide multi-file investigation. Do not delegate work you can finish yourself in a handful of tool calls, and do not use subagents to verify or double-check your own work. If one subagent can complete the task, use one rather than several, and keep spawn counts low.
```

Both of the studio's cases fall under its prohibitions: the short file read and the self-review.